**"Cannot start raw recording" in the Zoom Meeting SDK for Windows**

Raw recording that cannot start is caused by having no recording permission, according to the Zoom plugin's Windows reference in Anthropic's knowledge-work-plugins repository. It gives four options:

1. Wait for the host to grant recording permission.
2. Request permission with `RequestLocalRecordingPrivilege()`.
3. Supply `app_privilege_token` in the JoinParam:

```cpp
params.app_privilege_token = recording_token.c_str();
```

4. Join as host using `onBehalfToken`.